**`thread_not_found` during no-token recovery**

`thread_not_found` can come back when a developer adds a `user` message to a message thread to continue an unfinished turn. In Resumable Messages, a Claude Platform beta, the response to it is to send the full conversation in a new create request. A new create request with the full conversation is also the general rule for a thread whose turn has no usable resumption token. The exception is a request that only adds a `user` message.